**Forum answer: "My Go code streams Claude's replies. Can I batch those requests?"**

> I describe thousands of chart images with `claude-opus-5-6`. Each call uses vision, a cached prompt and streaming. What survives if I switch to the Message Batches API?

The images and the caching survive. The Message Batches API runs Messages API requests asynchronously and supports most of their features, including vision, tools and caching. Streaming has to go: `stream` is one of the settings a batched request may not include. The others are `speed`, `fallbacks` and a `max_tokens` of 0, and async tools are also excluded.

Your control flow changes from one call per chart to three stages on `client.Messages.Batches`. Submit everything with `New`, call `Get` repeatedly until processing has ended, and collect the output with `ResultsStreaming`.

The name `ResultsStreaming` can mislead. What it streams is the sequence of per-request results. A successful one is an `anthropic.MessageBatchSucceededResult`, and the response sits in its `Message` field. You pull the text out by walking the content blocks and keeping those that are `anthropic.TextBlock`:

```go
descriptions := map[string]string{}

stream := client.Messages.Batches.ResultsStreaming(ctx, batch.ID, anthropic.MessageBatchResultsParams{})
defer stream.Close()
for stream.Next() {
    result := stream.Current()
    switch r := result.Result.AsAny().(type) {
    case anthropic.MessageBatchSucceededResult:
        for _, block := range r.Message.Content {
            if text, ok := block.AsAny().(anthropic.TextBlock); ok {
                descriptions[result.CustomID] += text.Text
            }
        }
    default:
        fmt.Printf("[%s] did not succeed\n", result.CustomID)
    }
}
if err := stream.Err(); err != nil {
    log.Fatal(err)
}
```